**From a block of pasted text to separate entries**

Data analyst Wei has copied a long block of saved context from his former AI provider and has Claude Desktop open at the memory import screen. He wonders whether he must break the text into pieces himself.

Claude does that work. In the new memory experience, Wei pastes the exported text into the text box and clicks "Add to memory." Claude extracts key information and stores it as individual memory entries, which he can review in the memory panel.

That review matters. Memory imports are experimental and still in active development, so Claude may not always successfully incorporate imported memories. If an item such as his preferred query style is missing, he can add it by asking Claude in chat. Imports are available on the Free, Pro, Max, Ultra, Team and Enterprise plans.